"People ask Claude for a chart and all they get back is text." That is the ticket waiting for an IT administrator at a logistics firm, a day after staff started using Sisense MCP, the connector that links Claude to Sisense analytics.

One skipped setting produces exactly this symptom. The Sisense MCP listing in the Claude marketplace tells admins to do one thing first, which is to add this entry to Sisense's CORS allowed origins:

```
https://*.claudemcpcontent.com
```

Without the entry, charts and dashboards don't render, and users get text only. The change is made on the Sisense side by an admin. With the origin allowed, charts and dashboards can appear in the conversation as live Sisense visualizations that users can explore.